Not every incompatible change in Anthropic's Java library for the Claude API waits for a major release. If a change is expected to leave the vast majority of users unaffected in practice, it can ship in a minor version. The same goes for edits to internals that happen to be public without being meant or documented for outside callers. These two cases are the exceptions to SemVer, the semantic versioning convention that the Anthropic Java SDK otherwise generally follows.